**First step when Claude reports a refused call in Code Mode**

A report from Claude that a tool call was refused may not include the exact error, so ask Claude for the error text. This is the starting point for diagnosing refusals in Code Mode, the experimental Claude Code feature that runs tool calls from JavaScript written by Claude. One possible cause is that a `PreToolUse` hook of yours never gave a decision on the call. Two messages point to that cause: `the hook did not finish` and `the hook failed`.